The official MCP Registry, in preview, is not intended for direct consumption by Model Context Protocol (MCP) host applications. Host applications should consume other MCP registries instead, such as downstream marketplaces of MCP servers. They do so through a REST API that conforms to the OpenAPI spec defined by the official MCP Registry, which gives those registries a standardized interface.